Four offerings share one model list for the browser and computer use SDK toolsets, the beta Python and TypeScript classes that let Claude operate a browser or desktop: the Claude API, Claude Models on Google Cloud (Anthropic managed), Claude Models on Google Cloud (Google managed) and Microsoft Foundry (hosted on Anthropic). The list has 14 entries, more than any other platform's:

- Claude Opus 5.6, 5.5, 5 and 4.8
- Claude Sonnet 5.6, 5.5 and 5
- Claude Haiku 5.5
- Claude Fable 5.2, 5.1 and 5
- Claude Mythos 5.2, 5.1 and 5